To spare users from switching between apps or browser tabs, Anthropic placed Claude in a sidebar beside the Google file itself. Claude in that sidebar can read whichever document, spreadsheet, or deck is open, recognize the current selection of text, cells, or slides, and edit the file directly. The sidebar belongs to the Claude for Google Workspace add-on, in public beta as of October 6, 2026.